**Handling activation errors that have no code to match**

Error handling that branches only on `error.details.error_code` will miss one case in customer-owned storage for Enterprise Frontier Safeguards (beta). If Anthropic won't accept a Google Cloud Storage bucket's name, its region, or its project number, the Claude Admin API leaves that field out. The request to activate the External Storage, Anthropic's record of the bucket, comes back as a 400 error, and the remedy is written in its `message`.